# Preflight checklist for an async tool loop on the Claude Messages API

Run through these items before the first request. Async tools let your application keep a slow tool working in the background while the conversation with Claude continues.

**Environment**

- [ ] The model is one that supports async tools.
- [ ] The Anthropic SDK is at its latest version.
- [ ] The SDK can find a credential. For work on your own computer, sign in with the CLI to get one.
- [ ] A C# build of Anthropic's example program targets .NET 9 or later.

**Architecture**

- [ ] The program doesn't depend on the SDK's tool runner. That helper lacks support for async tools, so your code owns the loop and calls the Messages API itself.

**Client**

- [ ] The retry count has been considered. The SDK's default is 2 retries for a failed request. With a call running in the background, a short overload of the API could exhaust those retries and end the loop. Anthropic's example allows up to 10.

**Tools**

- [ ] The `tools` array includes the wait tool, with the type `wait_20261101` and the name `wait`.
- [ ] `max_wait_seconds` has a value. The example uses 600 and lists the wait tool last.

In Python, the client and tool items look like this:

```python
import anthropic
from anthropic.types import ToolUnionParam

client = anthropic.Anthropic(max_retries=10)

MAX_WAIT_SECONDS = 600

tools: list[ToolUnionParam] = [
    {
        "name": "list_packages",
        "description": "List the packages in the repository.",
        "input_schema": {"type": "object", "properties": {}},
    },
    # The declaration of your slow tool goes here.
    {"type": "wait_20261101", "name": "wait", "max_wait_seconds": MAX_WAIT_SECONDS},
]
```